Strand AI is a company that builds AI models for predicting missing biological readouts from data that researchers already have. It offers a connector for Claude, listed in the Claude marketplace under the name Strand AI, whose stated purpose is to predict spatial proteomics from H&E histology slides. Researchers add the connector to Claude in order to work with those predictions.